To find what the Enterprise Frontier Safeguards (EFS) CloudFormation stack created for a Claude Platform customer's S3 bucket, check the stack outputs. The ARN of each of the seven IAM roles appears as `IngestRoleArn`, `ReadRoleArn`, `MaintenanceRoleArn`, `MediaErasureRoleArn`, `VerifyRoleArn`, `TranscriptsRoleArn` or `ReviewRoleArn`. The encrypting KMS key is reported as `KeyArn`, the shared region of key and bucket as `BucketRegion`, and the bucket itself as `BucketName`. The file's version, "2", comes out as `TemplateVersion`.